**`compaction_control` and other removals in Python SDK v1.0**

`compaction_control`, a client-side option of the tool runner in the Anthropic Python SDK, was removed in v1.0 on August 20, 2026. It went out with other long-deprecated surface. The legacy Text Completions API was removed in the same release, and the SDK's Messages methods lost three parameters: `temperature`, `top_p`, and `top_k`. These named items were examples of what was removed, and the v1 migration guide lists every change with before-and-after snippets.